With automated checks now running on uploads, the security manager at a solar installation company proposes dropping the human read-through of the instruction folders that staff add to claude.ai. It would save two reviewers several hours a week.

Those checks are Skill content scanning, which Claude Enterprise organizations can enable for custom Skills in claude.ai and Claude Cowork. Each scan looks for signs of malicious behavior, including hidden code execution, transfer of the organization's data to an outside service, and instructions that tamper with Claude's safeguards.

An organization that has scanning available should turn it on, using the **Plugin security scanning** setting. The manager's proposal goes too far, though: scanning complements the manual review checklist and does not replace it. Reviewers still read all Skill directory content, test scripts in a sandbox, verify that no credentials are hardcoded and confirm where external URLs point.